**Where to say it so every channel gets it**

Olivia, a brand manager, told Claude the company's new product spelling in a private Slack channel and again in a group DM. Claude still uses the old spelling in the public #marketing channel.

Claude Tag reads and saves memory according to where it is working. Channel notes apply to one channel, and workspace notes apply across the workspace.

- In a public channel, Claude reads that channel's notes and the workspace notes, and saves to either one, using the workspace notes for something that applies across the workspace.
- In a private channel, it reads that channel's notes plus the workspace notes (read-only), and saves only to that channel's notes.
- In a group DM, it reads and saves only that group DM's notes.

Olivia should give the spelling in a public channel and say that it applies across the workspace. Other workspaces stay separate.